**Does a warning attached to a document reach the reader?**

Amara, a product manager at a gym chain, is reviewing a plan to attach "may be outdated" notes to membership documents. She asks two things: will members see a caution, and will the internal note appear among the quoted evidence?

The Claude Cookbook's citations example, which uses `claude-sonnet-5-5` through the Claude API, shows both outcomes. Its PetWorld loyalty article carried a warning in `context`, the document field that Claude can use but cannot cite. Claude answered, then ended with this text block:

"Please note that since this information is from an article that hasn't been updated in 12 months, some details of the program may have changed. It would be best to verify the current terms with PetWorld directly."

That closing block had no citations. All three citations in the response quoted only the article's `data` text, never the warning itself.